Enterprise governance of Agent Skills separates security into two questions. The first is whether Skills are safe in general, which is a matter of platform-level security considerations and is covered in the Agent Skills overview. The second is how to vet one specific Skill. For that, enterprise admins and architects use two instruments before approving deployment: a risk tier assessment, which rates risk indicators by concern level, and a review checklist of concrete inspection steps.